Time savings from a chat stop when you step away, because each move depends on your direction. Getting past that limit takes two things: passing an entire workflow to the AI, and having a way to know whether what comes back deserves trust. Claude Academy's beta course for life scientists, AI Fluency for Scientists, calls this working agentically and covers it in the lessons grouped under "Learn to work agentically".